**Q: So the 5-Minute Final Review in the earnings-analysis skill means clicking every single link in the report, right? That sounds like more than five minutes.**

Not every link. In the anthropics/financial-services repository, the earnings-analysis skill's 5-Minute Final Review, the quick pass before an earnings update is sent to the user, works by sampling on this point. It tests 3-4 hyperlinks to see whether they work with Ctrl+Click, and it spot-checks 3-4 figures or tables for sources with clickable hyperlinks. Charts are not sampled: the review confirms that all 8-12 are embedded, numbered and captioned. It also checks that the report runs 8-12 pages, "not 6, not 15".